**Worked example: an online shop and the Windsor.ai plugin for Claude**

Suppose a shop owner advertises on Google Ads, measures traffic in Google Analytics 4 (GA4) and sells through Shopify. She wants to see ad spend beside sessions and revenue.

*Does the plugin fit?* The Windsor.ai listing in the Claude marketplace says one question can compare Meta Ads and Google Ads spend with GA4 sessions and Shopify or HubSpot revenue. It positions the plugin for cross-channel reports, SEO, social media, PPC (pay-per-click advertising), CRM and ecommerce, whether the user has one ad account or several. Her question is of that kind.

*Which plan?* She needs three sources. The free-forever plan, which asks for no credit card, includes only 1, so it falls short. Paid plans start from $19/month (billed annually) for 3 sources, which matches her count.

*Connecting.* To add Google Ads, GA4 and Shopify, she asks Claude for the sign-in link for each.

*Acting on the answer.* Say she decides to rework her Google Ads account. Through the plugin she can pause or enable what is there, set budgets, choose bidding strategies, and set a target CPA (cost per acquisition) or ROAS (return on ad spend). Geo and language targeting, ad schedules, keywords, negative keywords and Customer Match lists can be set too. She could also create a Search or Display campaign with ad groups and responsive search ads. The listing says Claude would ask her to confirm each change first and that the new campaign and ads would be created paused.